# Briefing: the reference merchant MCP server in anthropics/commerce-agents

**What it is.** When the merchant agent from anthropics/commerce-agents runs on the Managed Agents API (beta), it reaches a business's back-office systems through an MCP server that the business hosts. The repository supplies a reference version, `merchant-mcp-server`, which sits over a `MerchantBackend` and is the part a deployer replaces. It stages every change and applies one only when the platform's approval prompt has been answered. This command serves it at `127.0.0.1:8201/mcp`:

```bash
python merchant-agent/managed-agents/merchant-mcp-server/merchant_mcp_server.py
```

**Where its tool descriptions come from.** At startup the server reads them from the tool registry, `merchant_agent.tools.registry`.

**What else depends on that registry.** The custom tools in the hosted agent's manifest, `agent.yaml`, are derived from the same registry. Those are the four presentation tools that the business's portal executes: `present_metrics`, `present_digest`, `present_change_preview` and `present_suggestions`. The manifest's companion file, the system prompt `system.md`, has a different origin, `merchant_agent.prompt`. A script named `scripts/check.py` compares the custom tools, `system.md` and the tool lists in the managed-agents README with the sources they come from.

**Where its enforcement is documented.** The file `docs/safety.md` sets out what the server enforces. One example from the managed-agents README is that provenance and guardrail checks run on every stage and every apply.

**What changes for production.** The server has its own README, and the identity section there describes the change that a production deployment makes. A team preparing to go live thus has two places to look: `docs/safety.md` for the enforced rules and the server README's identity section for the production change.